A technical writer is preparing an onboarding guide and needs an exact inventory of what Claude can call once it is linked to the company's code search system. A vague summary will not do, because readers will look for the names as they appear.

Her company uses Sourcegraph, so the relevant item is the Sourcegraph connector for Claude, which connects Claude to Sourcegraph's code intelligence APIs. Its listing in the Claude marketplace names 13 tools:

- `commit_search`
- `compare_revisions`
- `deepsearch`
- `deepsearch_read`
- `diff_search`
- `find_references`
- `get_contributor_repos`
- `go_to_definition`
- `keyword_search`
- `list_files`
- `list_repos`
- `nls_search`
- `read_file`

She copies the 13 names into the guide as written. For a one-line account of what the Sourcegraph connector does as a whole, she cites the listing's claim that it enables semantic code search, symbol lookup, file retrieval and repository navigation.